# Five misconceptions about user profiles on Claude Platform

A user profile is a record, created with `POST /v1/user_profiles`, that represents one end customer of your Claude API integration. These beliefs about it are wrong.

**"Anthropic must be told who the customer is."** Identifying information isn't required, either to create a profile or to use one. What the profile does is let Anthropic distinguish that customer's traffic from yours and from other customers', so that a restriction or ban can target one profile instead of your whole organization.

**"Only an Admin API key can manage profiles."** No Admin API key is needed. Creating and managing profiles takes an access token for the organization that serves your end customers, carrying the `workspace:developer` scope. Workload Identity Federation is one way to get it. The credential must also have the developer role or higher. Sending an ID asks for less: any credential from that organization that can call the Messages API will do.

**"Profiles map to workspaces."** They belong to the organization, and an ID works through any workspace in it, so don't create a profile for a workspace. The exception is a workspace with a different user profile attached, an attachment you can't swap out or remove.

**"The API works out the access type."** Omitting `access_type` always yields `application`, the value for a customer who uses your product. A company that buys API access from you, through your gateway for instance, needs `passthrough`, and you have to send that value yourself.

**"Any customer detail can go in a profile."** Protected health information (PHI) can't. The user profiles API isn't a HIPAA-eligible service, so keep PHI out of the profile entirely.